**A developer swears they never set a gateway URL in their terminal, but their Claude Code session is on an LLM gateway and can run dynamic workflows that we disabled. Where else could the URL come from?**

A shell is only one possible origin. `ANTHROPIC_BASE_URL`, the variable that points Claude Code at an LLM gateway, can also come from a settings file, and that includes a repository's `.claude/settings.json`. Check the repository they're working in as well as their shell.

Wherever the variable originates, the effect is the same: dynamic workflows can run in that session although they're turned off on the Claude Code admin settings page (claude.ai/admin-settings/claude-code). To keep them off, set `disableWorkflows` to `true` in a managed settings file or MDM policy.